**A colleague stored our service key in a vault, and nobody kept a copy. Can I fetch it back through the API?**

You can't recover the value. Secrets in Claude Managed Agents (beta) vaults are write-only, so reading a vault returns metadata only. You can still put the stored key to use, though. Vaults are workspace-scoped rather than tied to the person who created them: anyone with the developer role or higher in the API workspace can create vaults, read their metadata and attach them to sessions. If you hold such a role, pass the vault in `vault_ids` when you create a session. Keep in mind that every other developer-or-higher member of the workspace can attach it too.